**If I push a fix to the code-modernization plugin but leave the version alone, will Claude Code users still be offered the update?**

No. The changelog for the code-modernization plugin in the anthropics/claude-plugins-official repository states that Claude Code only offers an update when the plugin's version number changes. That number lives in `.claude-plugin/plugin.json`, and each release gets a new one there. A change that keeps the same number in that file will therefore not be offered to people as an update.